After pulling the tunnel proxy image for a veterinary clinic's appointment assistant, a developer goes looking for a second download. She expects a separate installer that produces certificates and fetches the tunnel's token, and she finds none.

No extra download is needed. For MCP tunnels on Claude Platform, which are in research preview, that work belongs to the setup component. It is a binary named `setup` that ships inside the same `mcp-proxy` image. How it gets run depends on the deployment. On Docker Compose, the developer invokes it herself:

```bash
docker compose run --rm setup <subcommand>
```

The subcommand is `init` for attaching to or creating a tunnel, or `renew-cert` for issuing a new server certificate. If the clinic later deploys with Helm, the chart's hooks and CronJobs run the `setup` binary, so she can rely on those in place of the Compose command.